**Q: Is there a way to look up a Claude model's context window from code with the PHP SDK, so I don't have to hardcode the number?**

There is. `$client->models->retrieve($id)` fetches a single model from the Claude API by its ID, and the `maxInputTokens` property on the result is that model's context window:

```php
$model = $client->models->retrieve('claude-opus-5-6');

echo $model->maxInputTokens, "\n";
```

The property name doesn't mention a context window, so it's easy to overlook. If you need to discover model IDs first, loop over `$client->models->list()->pagingEachItem()`, which yields every model, and read each one's `id`.